Every blocked action from a map publisher's tile-processing agent lands in one bucket called "rejected", which tells the support engineer nothing about what to fix.

Claude Managed Agents marks such tool-use events with a top-level `evaluated_permission: "deny"`, and three different causes can lie behind that value. The event's `evaluation` object distinguishes them:

| What the event shows | Cause |
|---|---|
| `evaluation.type` is `auto`, `reason_code` is `"high_risk"` | The server evaluated the call as high-risk. |
| `evaluation.type` is `auto`, `reason_code` is `"indeterminate"` | The server reached no determination and did not hold the call for approval, for example because the organization is out of credits or at a spend limit. |
| No `evaluation` object | The agent named a tool that isn't enabled in the session. |

`auto` is the policy under which the server evaluates each call, and `reason_code` sits inside `evaluation.evaluated_permission`. Check that `evaluation` exists before reading into it.